**Q: Am I right that the BoldTrail plugin for Claude handles day planning too, meaning tasks, appointments and some kind of priority list?**

That's correct. The BoldTrail plugin for Claude can create tasks and complete them, and it can book appointments with contacts. It can also give you a short, prioritized to-do list for your day. One way to combine these is to ask for the day's list in the morning, book an appointment with a contact, and complete tasks as you finish them. Each of these actions is performed as you, under the BoldTrail account that you signed in with.